**Three kinds of consistency in the brief-section-drafter skill, compared**

A draft produced with the brief-section-drafter skill, from the litigation-legal plugin in Anthropic's claude-for-legal repository, has to fit the firm's style, the court's rules and the party's earlier submissions. The skill handles each differently.

| Consistent with | What the skill asks of Claude | What it warns against |
|---|---|---|
| House style | Match citation format, structure and tone | An inexact match to the citation format |
| Court requirements | Research the forum's local rules and the judge's standing orders | Relying on preferences or on "what this judge usually wants" when the rule is checkable |
| Prior submissions | Echo key framings | Repeating earlier text |

House style has four parts. Citation format is Bluebook, ALWD or local and is matched exactly, with signals, pincites and parentheticals following house practice and confirmed against the local rule. Structure is how the firm organizes arguments, such as CRAC, topic sentences first, or headings that argue versus headings that describe. Tone matches the seed brief and may be aggressive ("Defendants' argument is meritless") or measured ("The evidence does not support Defendants' position"). Length follows the local rule or standing order.

Court requirements cover length, formatting, citation and filing. Claude is told to cite the local rule number or standing order section in its drafting notes and to confirm currency, since local rules change.

For prior submissions, echoing means keeping the same key terms, the same framing of the central issue and the same characterization of the other side's theory. That reinforces the theory of the case and keeps the record coherent. Repeating means lifting whole sentences, reusing distinctive phrasings until the tribunal notices, or restating an argument verbatim without advancing it. The skill cautions that a rebuttal sounding like a re-read of the opening loses ground.